Mid-conversation system messages, the `role: "system"` entries in `messages` of the Claude Messages API, are treated as coming from the application operator. When one relays input, that input should come only from the conversation's own end user. Third-party content stays out: tool output, retrieved documents, and similar material belong in `tool_result` blocks, which are sent inside `user` messages.